**Should your Claude profile be public or private?**

A Claude profile is the page at claude.ai/u/your-username where you can share artifacts you've made. Profiles are in beta on Ultra plans. Yours begins private unless you choose otherwise, and going public takes a Pro, Max, or Ultra plan and a region where public profiles are offered.

**Choose public if you want other people to see your work.** They can see your username, name, profile photo, bio, links, achievements, collections, and the artifacts you've added, with view, reuse, and heart counts. Visitors who aren't signed in can open the page as well, though it withholds your name, photo, and heart counts from them. People in some regions can't view profiles.

**Choose public and trim it if an achievement is your only concern.** Open your achievements and select "Hide from your profile" for the one you don't want shown.

**Think twice if you expect to reverse the decision.** A shared link to a public profile can generate a preview with your name, username, view and artifact counts, and as many as two of your artifacts. An avatar you chose can appear in it, while an uploaded photo can't. Other apps may hold on to that preview after you edit the profile or make it private.

**Choose private knowing its limit.** If you belong to a Team or Enterprise organization, its members may still see your username, account name, photo, and the artifacts you've shared there.

To change the setting where public profiles are available for your account, click your initials or name in the lower left corner, click "Profile," select "Private" or "Public," and turn Public profile on or off.